A newsroom's data team is preparing for election night, and Kwame wants to check and adjust the usage ceilings on the team's workspace from the Rust operations tool he already runs.

Workspace rate limits in the Anthropic Rust SDK sit under `client.organization().workspaces().rate_limits()`, which has just two methods. `list(RateLimitListParams)` sends `GET /v1/organizations/workspaces/{workspace_id}/rate_limits`, and awaiting it returns `Page<WorkspaceRateLimit>`. `update(RateLimitUpdateParams)` sends `POST /v1/organizations/workspaces/{workspace_id}/rate_limits/{rate_limit_id}` and returns a single `WorkspaceRateLimit`.

Kwame calls `list` to review the limits on the workspace and `update` to change one of them. The update path names both the workspace and the individual rate limit, so the call targets one limit in one workspace. This accessor has no `create`, `retrieve` or `delete` method.